The `error` event is how the Claude Messages API occasionally reports a failure inside a server-sent event stream. Its data has `type` set to `error` and a nested `error` object with its own `type` and `message`. During periods of high usage, that nested type might be `overloaded_error`, the condition that would normally correspond to HTTP 529 in a non-streaming request.

```sse
event: error
data: {"type": "error", "error": {"type": "overloaded_error", "message": "Overloaded"}}
```